A developer who just joined an energy utility inherits an internal outage-report assistant on Claude Platform. A handover note says "sort out Anthropic's safeguards program", and nobody remembers whether the company qualifies. She is about to start chasing legal and finance for application details.

A quick check may save that work. In the Claude Console, she opens the Programs page at https://platform.claude.com/settings/programs. If the page shows **Enterprise Frontier Safeguards**, the company is already eligible for the beta program, known as EFS, and she can go directly to step 5 of the application process, Finish setup.

This check belongs to the platforms that use the Verification Portal, Anthropic's site for applying to programs: Claude Platform, Claude Platform on AWS, and Claude Models on Google Cloud (Anthropic managed).